"Fixed output" is the reason that Claude Platform gives for classifying two typical offerings as non-promptable, as opposed to promptable, a distinction based on what end customers can do. The first offering is expense categorization, in which an end customer submits a transaction and receives a category taken from the developer's own list. The second is product descriptions, in which end customers browse a catalog and read descriptions written from the developer's product data.